A file can be lost from the user's computer and from the file server at once, without the user approving any deletion, during a task in Claude Desktop on third-party (3P) on Windows. The trigger is a shell command from the agent that was meant to save or rename the file. The risk applies to network folders that Windows keeps available offline through Offline Files, a redirected Documents folder being one example, so administrators should tell users not to attach them for tasks.